**Storing recorded end-user conversations during a thinking diagnosis**

Diagnosing why a Claude model such as Claude Opus 5.5 loses earlier reasoning under preserved thinking (the check tying `thinking` blocks to their conversation) leaves you with files of end users' conversations that cannot be redacted. Version control should never receive them, and an eval set built from them is equally off limits for commits. Place the files outside the repo or have version control ignore them, analyze them only on a machine allowed to hold such data, and remove them afterwards. These files are the Claude API request captures.